Beta is the status a developer meets on both platforms where agent events can be pushed to an HTTPS endpoint. One platform is the Claude API and the other is Claude Platform on AWS. An application on either can subscribe to event types like `session.status_terminated` and be told when they occur, through the feature called Claude Managed Agents webhooks.